A project manager at a construction firm wants Claude both to reach his team's Notion pages and to turn them into agendas in the house format. He understands that two pieces are involved and asks where to begin.

Anthropic's article "Extending Claude's capabilities with skills and MCP servers" (December 19, 2025) gives the step for combining them: "Connect an MCP server, then add a skill that uses it." A Model Context Protocol (MCP) server gives Claude access to an external system, and a skill teaches Claude what to do with that access.

He would first connect the Notion MCP server, which searches, reads and creates pages. Then he would add a skill such as Notion's Meeting Intelligence, which defines which pages to search, how to structure outputs and what sections to include. Anthropic advises watching for conflicting instructions between the server and the skill.